A developer approving a pending spend limit increase request through the Claude API may get back HTTP status 403. The beta endpoint involved, Approve Spend Limit Increase Request (`POST /v1/organizations/spend_limit_increase_requests/{spend_limit_increase_request_id}/approve`), has exactly one error code of its own, and that code is paired with status 403: `sandbox_egress_restricted`. No other endpoint-specific code is listed for it, although the API's general HTTP errors can also occur on the same call.